An online shop uses Claude to tag product listings with a color and a category. The job is routine, yet the developer sees more output tokens billed than the short tags explain, and he wants Claude to skip its working-out and reply straight away.

The extra tokens can come from thinking, the reasoning Claude does before it answers. Thinking is on by default in the Messages API and is billed as output tokens whether or not it is shown. This request field turns it off:

```json
"thinking": {"type": "disabled"}
```

The value works only on models that accept it, and just a few models let a developer turn thinking off. He needs to confirm that his model takes `"disabled"` before relying on it. Lowering effort, the setting that changes how readily and how deeply Claude thinks, is the better first step for routine requests that cost too much.